# Questions and Answers on the Code Modernization Pane and the Legacy Tree

*The live progress pane is an early-access feature of the Code Modernization plugin for Claude Code.*

**Which folder does the pane treat as the old code?**
The `legacyDir` option names the read-only tree, and its default is `legacy`. Like `system`, `track`, `panel`, `xray` and `commandPrefix`, it is set in `/config` or under `pluginConfigs` in settings.

**Does the pane protect that folder from edits?**
No. It only watches, and it does not block or rewrite any edit or command. The workspace's own permission rules keep the legacy source read-only by denying `Edit(/legacy/**)`.

**What happens when Claude reads a legacy file?**
With `xray` on, which is the default, analysis context is attached to the read.

**Can the way the pane writes commands be changed?**
Yes. `commandPrefix` sets it, starting from the default `/code-modernization:modernize-`.

**How is the size of the code measured?**
In lines where the plugin's map supplied them, and in bytes of source where the units were read off the tree. One file counts for 400 KB at most, which stops a binary in a test folder from standing as the system's bulk.

**Where is the pane's own code, and how is it tested?**
The module is `hooks/register.ts`, which binds the engine at `session.start` and wires the hooks; it calls only plain functions under `hooks/`. Running `claude plugin test .` executes the tests in `tests/` for parsers, layout, estates in eight stacks, and the hooks through the engine's own `$`. Running `tsc -p .` typechecks them against the declaration file that `/plugin-types` writes into `.claude/types/`.